Each call that a task makes to the Claude API involves a wait for the response to start. The task also waits while output tokens arrive at a certain rate, and it spends further time outside the model. Adding those three contributions gives an approximate breakdown of wall-clock time, the task-time equation:

> task time = calls × time to first token + output tokens ÷ output speed + everything else